**We're reviewing our agent design before adopting message threads with async tools. Which setups predictably end in `thread_not_found`?**

On a Claude Messages API message thread, expect that 404 error in four cases. A running result reports a call as still working, and a late result is sent afterward for an earlier call.

* The tool was defined by a `tool_addition` block: both running and late results.
* The thread starts at a `compaction` block: late results.
* The preceding response has an unfinished server tool call, MCP connector call, or run of Claude's code: both running and late results.
* The preceding response ended the turn, and the thread's `tools` has a server tool: late results.

The error can occur outside these cases too. To recover, replay the conversation in a new create request that includes the result.